**Claude apps gateway: a malicious OIDC provider is out of scope**

The Claude apps gateway threat model does not cover a malicious OpenID Connect (OIDC) provider. The provider, which is the identity provider that developers sign in with, signs the id_tokens that the gateway trusts. A malicious one can therefore assert any identity. The provider counts as your infrastructure, so securing it is your responsibility, as is securing the gateway host, the other out-of-scope threat.